A student pasted a snippet into his Claude Code settings, then ran `claude plugin install`. The command succeeded but warned that the settings file `does not load (...), so Claude Code ignores the whole file`. He needs to decode the part in parentheses.

That text names the error, in one of these forms:

* `its "<key>" is not valid` says the quoted setting has a value Claude Code doesn't accept; the Claude Code settings reference lists the values it takes. If more than one value fails, only the first setting is named and the rest are counted, as in `its "permissions" and 1 other value are not valid`.
* `it is not a JSON object` says the top level of the file isn't a JSON object, for instance when it is an array.

After fixing it, he reruns the command if its change is missing from the file.